**Knowing when a Claude Code background agent needs you or is done**

To learn that a background session is waiting on input or has finished, a Claude Code user can rely on the `Notification` hook, which fires with `agent_needs_input` in the first case and `agent_completed` in the second. Finished code work in a worktree no longer ends with a question either, since the agent commits, pushes and opens a draft pull request. Both behaviors belong to `claude agents` and arrived in version 2.1.198.